"Passes unchanged" needs something to be measured against, and that baseline is the default install before any reachability gate is applied. Claude writes regression tests meant to pass there and to keep passing, unmodified, once all gates are in place. The tests span the basic functions of a default install, for example login, search, feeds, API writes, the front end, and creating and editing content. If reading shows that a gate would break even one check, the gate fails the zero-behavior-change standard and gets reworked or dropped. The Claude Security plugin's attack-surface-analysis skill requires this suite in Stage 1, Default Attack Surface Reduction.